**Reply to a procurement analyst about Claude on Amazon Bedrock**

Hi Dana,

You forwarded two links and asked whether they are enough for the budget file on our use of Claude through Amazon Bedrock. Our services call Bedrock's `bedrock-runtime` endpoint, which is the one with the `InvokeModel` and `Converse` APIs. Only one of your links is a pricing reference.

The link on `docs.aws.amazon.com` should stay. It opens the Bedrock pricing guide, a part of the AWS Bedrock user guide and AWS's pricing documentation for the service:

https://docs.aws.amazon.com/bedrock/latest/userguide/bedrock-pricing.html

Your other link is a post on the AWS blog, titled "Introducing Claude Sonnet 4.5 in Amazon Bedrock". It introduced the availability of Claude Sonnet 4.5 on Bedrock, so please file it under background reading:

https://aws.amazon.com/blogs/aws/introducing-claude-sonnet-4-5-in-amazon-bedrock-anthropics-most-intelligent-model-best-for-coding-and-complex-agents/

That leaves the file two references short. Pricing for Claude on Bedrock is covered in three places, split between the two companies:

| Reference | Publisher | In your file? |
|---|---|---|
| Bedrock pricing guide | AWS | Yes |
| Amazon Bedrock pricing page | AWS | No |
| "Cloud platform pricing" | Anthropic | No |

The names of the two AWS items look alike, but they are separate pages at separate addresses, so citing the guide doesn't cover the pricing page. Once you add the pricing page and Anthropic's "Cloud platform pricing", send the file back and I will list the model IDs that our services use beside them.

Thanks,
Priya